`deniedMcpServers`, the Claude Code setting for blocking MCP servers, takes an array of objects. Each object has exactly one key, chosen from `serverName`, `serverCommand` and `serverUrl`. The setting is unset by default, which means it blocks no server, and supplying an empty array has the same result. This `settings.json` blocks the server named `filesystem`:

```json
{
  "deniedMcpServers": [
    { "serverName": "filesystem" }
  ]
}
```